**Base URL, key and model name are all swapped and the calls succeed. Anything else to do before judging Claude's output?**

Take a look at the prompt. Those changes get an OpenAI SDK client talking to the Claude API through the compatibility layer, but output quality can depend on the prompt's history. If you adjusted it extensively while building on OpenAI, it is likely well tuned to OpenAI specifically.

Consider reworking it for Claude, using Anthropic's Prompting best practices guide as the reference. Since the compatibility layer is primarily intended for testing and comparing model capabilities, this rework is worth considering before you draw conclusions from a heavily tuned prompt.